A billion customers brought into the crypto economy is the goal named in one testimonial about Claude. The speaker expects Claude to help Coinbase toward that number and to help it build solutions for different customer segments, framing both as something "we think" will happen. The testimonial is from Senior Engineering Manager Varsha Mahadevan and appears on Anthropic's customer support solutions page.